**Getting a newsroom's app updates under control**

Half the reporters at Olu's newspaper postpone Claude Desktop updates for weeks, while the night desk dislikes restarts near deadline. Olu tracks versions in a spreadsheet and wants central settings.

Claude Desktop on 3P (third-party mode) groups its update keys in the Telemetry & updates category of its managed configuration. All seven also work with the Admin Console:

- `disableAutoUpdates`: Block auto-updates
- `installedUpdateEnforcementEnabled`: Restart to apply installed updates
- `installedUpdateEnforcementHours`: Installed-update enforcement window
- `autoUpdaterEnforcementHours`: Auto-update enforcement window
- `autoUpdaterIdleRestartHours`: Auto-update hold while Claude is in front
- `updateViaUpdatesHost`: Check for updates on releases.claude.com
- `releaseChannel`: Release channel

For the reporters who postpone, Olu looks at the enforcement keys. For the night desk, `autoUpdaterIdleRestartHours` is the relevant one.